Asking about pipeline, summarizing cases, creating campaigns, drafting updates, and reasoning across accounts, opportunities and more are the tasks that one Claude marketplace listing assigns to knowledge workers. By the listing's account, those tasks rest on real Salesforce data and are carried out from the chat. The product being described is the Salesforce MCP Server, listed on claude.com as the Salesforce Headless 360 plugin and marked Beta.